**Withholding by content scan has no fallback version**

Withholding is what the content scan does to a Claude Enterprise plugin when scanning is on and the served version's `content_scan` reads `processing`, `completed` with `fail` or `unknown`, or `errored` for a `reason` other than `scan_unavailable`. Members go without the plugin, and an earlier version is not served in its place. Clearing the scan with `pass` or `warn` lifts this block only. The plugin's installation settings must still make it available to the member.